Sofia's MCP tool finds the file where an application starts and points to it. She is unsure how little she can send and which extras are allowed.

The block she needs is `ResourceLink` in the Model Context Protocol (MCP) schema, version 2026-07-28. Its three required fields are `type` (always `"resource_link"`), `name` and `uri`. Seven more are optional: `icons`, `title`, `description`, `mimeType`, `annotations`, `size` and `_meta`. Every field except `type` is inherited from `Resource`, so a link describes a resource with the same field names that `Resource` uses.

```json
{
  "type": "resource_link",
  "uri": "file:///project/src/main.rs",
  "name": "main.rs",
  "description": "Primary application entry point",
  "mimeType": "text/x-rust"
}
```

Sofia could drop `description` and `mimeType` from this example and still have a complete link. Dropping `name` or `uri` would leave out a required field.